Marcus, the operations lead at an engineering consultancy, has finished designing who gets which Claude features and wants to switch everyone over before lunch. Two recent hires, however, were never placed on any team list.

For those two, the switch would lock features away. In role-based permissions on a Claude Enterprise plan, custom roles are assigned to groups, and members receive capabilities through the groups they belong to. A member migrated to the "Custom" role without group or role coverage loses access to all governed features, meaning the features that roles control.

Before migrating, Marcus confirms that every member he plans to move is in at least one group and that the group is assigned to a custom role. Membership in a group with no custom role assigned doesn't meet that condition. He checks this in Organization settings > Members and adds the two hires to the right groups first.